**`cannot unmarshal !!seq into map[string]string`, then the proxy exits. MCP tunnel, Claude Platform. Meaning?**

Your `routes` setting is written as a YAML list, and the proxy wants a map in which each name points to a URL. The compact form looks like this:

```yaml
routes: { name: http://host:port }
```

Written as a block with two entries, the same shape is:

```yaml
routes:
  mcp: http://your-mcp-server:8080
  auth: http://your-auth-server:8080
```

Remove the list syntax so that every route is a `name: URL` pair directly under `routes`, and start the proxy again. This applies to the proxy in the MCP tunnel stack, which is a research preview feature on Claude Platform.